Two items appear under "What's included" on the Claude marketplace page for a plugin that converts STEP, STL and other 3D/CAD files on Windows. One of them carries the label "Runs on your computer" and is named Cad Converter. The other is contenta-cad. Together these two components form the 3D CAD Converter plugin for Claude.